**When old reasoning gets removed on Claude Haiku 4.5, is the cache loss total or partial? I'm trying to estimate the damage.**

It depends on how early Claude first thought. Claude Haiku 4.5 by default keeps thinking blocks (the content blocks holding Claude's reasoning) only for the turn in progress. Once you send a user message that isn't a tool result, the Claude API removes every earlier thinking block, and the prompt cache for messages misses from the first removed block onward. The cached tools and system prompt are kept.

To estimate the loss, find the earliest thinking block in the history you send. If it sits in the first assistant message, that message and everything after it miss the cache. Thinking block clearing can change this default.